**The `hooks` key in `~/.claude/settings.json` on an SSH host**

The `hooks` key in the SSH user's `~/.claude/settings.json` on the host lists commands for the Claude Code engine to run, and can alert that one user in a Claude Desktop SSH remote session. Add it before the user starts the session, and replace `/path/to/alert-user.sh` with the script's path.

```json
{
  "hooks": {
    "Notification": [
      {
        "matcher": "permission_prompt",
        "hooks": [{ "type": "command", "command": "/path/to/alert-user.sh" }]
      }
    ],
    "Stop": [
      { "hooks": [{ "type": "command", "command": "/path/to/alert-user.sh" }] }
    ],
    "StopFailure": [
      { "hooks": [{ "type": "command", "command": "/path/to/alert-user.sh" }] }
    ]
  }
}
```

To test it, have the user start a remote session on the host and send a message. The script runs when Claude finishes responding.